A credential of up to 4,096 bytes fits in one header value when the Claude API sends OpenTelemetry spans to an endpoint, and the header's name can be up to 128 bytes. Several long values compete for space, though, because all names and values combined may total no more than 16,384 bytes. The count is capped as well, at 20. These are the request header limits for each telemetry destination.